Mei, a mobile developer, ran only two coding sessions this month while signed in to claude.ai, yet the usage figures in the app look far larger than two sessions could explain.

She also codes in Claude Desktop on third-party (3P), the mode tied to her company's inference provider, and with Claude Code in the terminal. On a device without the migration to Claude Enterprise turned on, each desktop mode lists only its own Code sessions. The transcripts, however, share one folder: **Code** in both modes and Claude Code in the terminal all keep them in `~/.claude/`.

Each mode reads the transcripts in that folder to count usage. The figures that standard Claude Desktop shows for `/stats` in **Code** therefore include sessions from both modes and the terminal. Mei should read that total as covering all three places, even though her session list is shorter.